Between shifts, a hospital pharmacist keeps several trading strategies saved and wonders which stocks in a market index currently fit them. He would also like to watch one strategy play out as a simulation.

The Claude marketplace lists a plugin called QuanterLab whose description covers each step. According to the listing, it can scan an index for candidates, run the user's saved strategies, and follow one of them as a simulated paper trade, which is a trade tracked in simulation. For the pharmacist, that means scanning the index, running the strategies he has already saved, and picking one to follow on paper. All three actions go through the user's QuanterLab account, so his own QuanterLab account is what the plugin works through.